**`attribution.sessionUrl` setting**

`attribution.sessionUrl` is a setting that Claude Code, Anthropic's agentic coding tool, added in version 2.1.183. It lets a user omit the claude.ai session link from commits and pull requests (PRs). The setting concerns two kinds of sessions, web sessions and Remote Control sessions, where that link would otherwise be part of the commit or PR.